**Claude in the daily practice of Anthropic's legal team**

Contract redlining, marketing review, and privacy impact assessments (PIAs) are areas in which Anthropic's own lawyers work with Claude day to day, by the company's account. Anthropic describes this practice of its legal team in a blog article, one of the resources named in the guide "Claude for the legal industry." The article's title is "How Anthropic uses Claude for legal work."